**"Claude with Amazon Bedrock": SDK version in the MCP tools lesson**

The Claude Academy course "Claude with Amazon Bedrock" includes a lesson on defining tools with MCP, and that lesson uses version 1 of the MCP Python SDK. Its server code begins with this line:

```python
from mcp.server.fastmcp import FastMCP
```

On version 2 of the SDK the line fails, because version 2 renamed `FastMCP`. Learners who set up the project themselves should keep the SDK below version 2.